Wonda, Wondr Health's Claude-powered AI coach, handles a participant's first 10-minute interaction with the weight management program. It collects the participant's "My Why," guides goal setting and answers questions grounded in Wondr's curriculum through a retrieval augmented generation (RAG) pipeline. It also starts building the trust that leads the participant on to a human coach. The team at Blank Metal, the engineering firm that built it with Wondr, says it is "not a generic chatbot, but a purpose-built coaching presence."